A legal-research startup generates long case summaries, and its loop sends follow-up requests a fixed five times because the developer can't tell when Claude has finished. Resumable Messages, a beta feature of the Claude API, provide a direct signal. A paused response carries a resumption token in `stop_details.resumption`, and the client keeps resuming while that object has the type `available`. Once no `available` token is present, the loop stops. At stops such as `end_turn` or `tool_use`, `stop_details` has no `resumption` field at all, so code must not assume that it exists. This Python SDK check reads the field only for the stop types that pause, where `response` is the latest final message:

```python
resumption = None
if details := response.stop_details:
    match details.type:
        case "max_tokens" | "server_timeout" | "pause_turn":
            resumption = details.resumption

keep_going = bool(resumption and resumption.type == "available")
```